Something went wrong in the background while Rafael, a build administrator, was using `mcpdo`. He wants to find the log, and on his build machines he'd like those working files kept in a folder he chooses.

`mcpdo` is the experimental MCP client in the `@modelcontextprotocol/inspector` package, and a local daemon holds its connections. The environment variable `MCP_INSPECTOR_DAEMON_DIR` sets the directory containing the daemon's socket, lock, token and log. It defaults to `MCP_STORAGE_DIR` when that is set, and otherwise to `~/.mcp-inspector`, so those are the places to look first.

```bash
export MCP_INSPECTOR_DAEMON_DIR="$HOME/build-daemon"
mcpdo connect my-server
```

Running `eval "$(mcpdo private)"` also sets this variable for the current shell. Beyond its own variables, `mcpdo` reads the same catalog, storage and secret-store variables as the other MCP Inspector clients.